An online store's shopping assistant runs on Claude Haiku 5.5 with `thinking: {"type": "disabled"}`. The developer tries to raise Claude's effort when a shopper asks for a detailed product comparison, and receives a 400 error saying effort cannot change when thinking is disabled.

The change uses per-message effort, the Claude API beta (header `mid-conversation-output-config-2026-07-01`) that sets a level through an empty system message. It fails when thinking is off in these combinations: Claude Opus 5 and Claude Haiku 5.5 with `thinking: {"type": "disabled"}`, and Claude Sonnet 5.5 with `thinking: {"type": "between_tools"}`.

There are two fixes. The developer can omit the `thinking` field altogether, which is named `Thinking` in the C# and Go SDKs. Alternatively, the request can send adaptive thinking:

```json
"thinking": {"type": "adaptive"}
```

Either choice lets the store's assistant vary effort during the conversation.